**SSE comment lines as keep-alives in MCP**

An SSE comment line is a line in a Server-Sent Events stream that begins with a colon and carries no event data, for example `:\r\n`. On Model Context Protocol (MCP) Streamable HTTP, revision 2026-07-28, servers are encouraged to emit one periodically on long-lived streams, in particular the `subscriptions/listen` response stream. It keeps intermediaries or client idle timeouts from closing the connection while no notifications are flowing. Clients must ignore these lines and must not treat them as malformed input.